Two colleagues open the same agent, and one of them saves an edit first. To stop the second save from silently overwriting the first, Claude Managed Agents (beta) lets the second request state which revision of the agent it was based on. If the agent has moved on since that read, the response is a 409 error and the update is not applied. The optional request field that carries this number is `version` (`Version` in C# and Go), whose smallest accepted value is 1.